A platform engineer at an online retailer wrote the small web service that hands Claude Desktop its settings. He deployed it from the shared tools repository, where dozens of developers can push changes, and he thinks of it as a glorified config file.

That service is a bootstrap server, the self-hosted HTTPS endpoint that returns each user's Claude Desktop configuration, and the app trusts it fully. Its response can set inference credentials, the egress allowlist, MCP servers, and every other key in the published schema. Compromise of the endpoint should be treated as credential compromise.

Three measures follow from that. He should restrict who can deploy the server, log every response it returns, and harden it the way he would harden any service that issues secrets.